**Just installed Claude Code. How do I stop prompt suggestions in VS Code, and why wasn't Dark mode selected at setup like in a walkthrough I followed?**

Claude Code 2.1.326 explains both. It added a setting to the VS Code extension, `claudeCode.promptSuggestions`, that turns prompt suggestions off. The same release changed first-run setup, the screens you see on first launch, to preselect the "Auto (match terminal)" theme. Earlier versions preselected Dark mode, so a walkthrough made before 2.1.326 may show Dark mode highlighted at that step while your install highlights "Auto (match terminal)".